The **Client authentication** tab of a Sign in with Claude (beta) app in the Claude Console configures signed-JWT authentication. First select the **Identity provider**, the issuer that signs your back end's tokens, or add one with **Register a new issuer**. Then set a **Subject pattern** that the tokens match in their `sub` claim, or set claim conditions under **Advanced match options**. Make these as narrow as your back end allows, because `auth.claude.com` accepts any matching token from that provider.